A fantasy sports site asks Claude Sonnet 5.6 for player projections as JSON and writes them into spreadsheet columns. The script grabs the first piece of text in the response and copies values in the order they appear. Some weeks, rebounds land in the assists column.

The site uses structured outputs on the Claude API, where `output_config.format` holds the response to a JSON schema. Three habits make reading that JSON reliable:

1. Check `stop_reason` before parsing, since a response that didn't finish normally may hold cut-short or non-matching JSON.
2. At `end_turn`, read the JSON from the last `text` block in the response's `content`.
3. Read values by key, because their order can vary.

The swapped columns come from skipping the third step. Looking up each statistic by its key name fixes them.